**When nobody answers the escalation either**

An owner can miss a page-severity finding, and the escalation group can miss it too. Anthropic's oncall-kit requires a team to decide ahead of time how that situation ends, whether by paging again under the pager's own escalation policy, posting to a wider channel, or knowingly accepting that the problem is "unattended until morning". The `oncall-setup` skill calls this final rung the terminal step and asks for it in its Interview phase.